**Q: The Programs page in the Claude Console now says Configure. Should I ask our cloud team to provision a storage bucket?**

That depends on which product you're using. On Claude Platform, **Configure** means access is granted, and the path splits from there:

* If your company uses Enterprise Frontier Safeguards (EFS), which is in beta, the next task is to add cloud resources. The EFS setup guide covers this under "Add cloud resources."
* If your company uses only Enterprise Data Controls, skip the request. You don't need a storage bucket of your own, and the EFS overview describes Enterprise Data Controls.

One set of terms covers both products, so having accepted the terms doesn't determine which path applies to you.